**Finance wants a memory figure from me by Friday. Our self-hosted Claude Managed Agents servers regularly have well over a hundred workflow agents going at the same moment. What number do I give them, and where does it get configured?**

Give them 8 GiB for each server, and add 1 GiB if you use the Files API. That recommendation covers servers whose dynamic workflow runs often approach 128 concurrent workflow agents, which is the most that one server runs with the default `scheduler.max_concurrent_turns`. Dynamic workflows are the beta feature in which an agent's script starts many agents and combines their results.

On Kubernetes, set the memory with `limits.memory` under `server.resources` in the server values file. On Docker Compose, you size the host. Budget 4 vCPUs per server alongside the memory.